**Q: I'm planning my first A/B test and I'm not sure how to frame it or how big the sample has to be. Does the GrowthBook Skills plugin help with that sort of planning?**

It does. GrowthBook Skills, a plugin in the Claude plugin marketplace, includes dedicated experimentation skills. Its listing says they walk you through designing statistically rigorous A/B tests, starting with hypothesis framing and metric selection and continuing to sample-size estimation. Once the design is worked out, the skills hand off what the listing calls a launchable spec. To plan an A/B test, run this command:

```
/growthbook:experiment-design
```